**What checks each layer of the Claude Code base action**

Configuration logic, prompt preparation and complete workflows each get their own type of test in the base action of Anthropic's anthropics/claude-code-action repository. According to the project's CLAUDE.md, configuration logic is checked by unit tests and prompt preparation by integration tests. For tests of the full workflow, the file to look at is `.github/workflows/test-base-action.yml`.